**Q: Setup of our self-hosted Agent Proxy for Claude Code keeps erroring. My usual approach is to take the proxy out and open the firewall wide until things work, then tighten up. OK here?**

Don't do that here. While you fix a setup error, leave the Agent Proxy and its rules in place, and open only the network paths that the Agent Proxy documentation lists. Broad rules have side effects: one that allows internal traffic, for example, can open the proxy's listener to the whole network, when it should be limited to the runners' real source range. Work from the exact error text instead, and apply the fix for that message.